**What format does the comparable company work come in with Market Researcher, and what's in it?**

It comes in Excel/spreadsheet format. The comps-analysis component of the Market Researcher plugin, listed in the Claude marketplace, builds comparable company analyses, often called "comps," which set a company beside similar firms. These analyses contain operating metrics, valuation multiples and statistical benchmarking. A valuation multiple is a ratio that relates a company's value to a financial measure. The listing describes the output as "institutional-grade," which is its own wording, and it names public company valuation among the uses that comps-analysis is suited to.